**Comparison: drafting and reviewing in three Snapchat Ads – Automations.app skills**

Skills in the Snapchat Ads – Automations.app plugin, which appears in the Claude marketplace on claude.com, differ in the kind of action that the plugin's listing assigns to them. Some draft new material, some review, and some do both. The table sets three of them side by side.

| Skill | Action | Subject |
|---|---|---|
| `snapchat-ads-api-report-plan` | Drafts and checks | Snapchat Marketing API reporting requests; stats grain, windows, pagination and spend units |
| `snapchat-ads-creative-direction` | Drafts or reviews | Snapchat Ads creative, hooks, scripts and format choices for mobile-first ads |
| `snapchat-ads-commerce-catalog` | Reviews | Commerce feed health, Collection Ads concepts and product-level results |

Two of these skills write drafts, but the drafts serve different purposes. What `snapchat-ads-api-report-plan` drafts is a reporting request for the Snapchat Marketing API, and it pairs that work with checks on stats grain, windows, pagination and spend units. By contrast, `snapchat-ads-creative-direction` drafts advertising material, namely creative, hooks, scripts and format choices intended for mobile-first ads, and it can review such material as well.

The commerce skill is described only in terms of review. `snapchat-ads-commerce-catalog` looks at how healthy a Snapchat Ads commerce feed is, at Collection Ads concepts and at results for individual products. Both it and the creative skill touch on ad ideas: the commerce skill reviews concepts for Collection Ads specifically, while the creative skill handles hooks, scripts and format choices for mobile-first ads.